**The Slack token in our Managed Agents vault expires April 15 and we now hold one good until May 15. Add it as a second credential?**

You don't need another credential; update the existing one in place. In the Claude Managed Agents beta, the PHP SDK's `$client->beta->vaults->credentials->update` rotates an OAuth credential stored in a vault. Send `'type' => 'mcp_oauth'`, the new `access_token`, the later `expires_at` and the new refresh token nested under `refresh`.

```php
$client->beta->vaults->credentials->update(
    $credential->id,
    vaultID: $vault->id,
    auth: [
        'type' => 'mcp_oauth',
        'access_token' => 'xoxp-new-...',
        'expires_at' => '2026-05-15T00:00:00Z',
        'refresh' => ['refresh_token' => 'xoxe-1-new-...'],
    ],
);
```